**Q: What are LG CNS and Samsung SDS planning to do as Claude resellers?**

Both companies were Korean launch partners of Anthropic's reseller program for the Claude Partner Network, and each stated its own aim. LG CNS said that joining strengthens how it supports customers in their AI transformation, and that it will continue to bring Claude to customers across industries and businesses, with a focus on agentic AI and agentic coding. Samsung SDS said that becoming a reseller marks a new phase in its work with Anthropic, and that by combining Claude with its industry expertise it will help grow AI adoption in Korea.